Auto-merge on bitbucket.org can merge a pull request before Claude has reviewed it, so disable it first when the branch already has an open pull request of yours. The risk comes from the push: Claude Code is able to commit your work and push it onto that existing pull request, although there are cases where it leaves your changes uncommitted. The command that does this is `/ship`.